# Acceptance test plan: the "Connect to Anthropic" button

The button under test asks Claude Platform for an enrollment link when clicked. The link opens Anthropic's Verification Portal so a customer can attach their user profile (the ID on our requests for them) to their Anthropic organization.

| # | Setup | Expected result |
|---|---|---|
| 1 | An admin or owner opens a fresh link and logs in | The **Link your partner profile** card shows our platform, the profile ID, their organization and the expiry |
| 2 | Select **Link profile** | **Profile linked** appears, and the tester remains in the portal with programs to view and apply for |
| 3 | Select **Skip for now** | The portal continues with nothing linked |
| 4 | A member without admin or owner rights opens it | **Admin access needed**; linking is blocked until they switch to an organization they administer or own, or an admin or owner opens the link |
| 5 | Wait past `expires_at`, about an hour, then open | **This invitation has expired**, with advice to ask us for another |
| 6 | Open one unexpired link twice | Both opens work |
| 7 | Click the button twice, then open the first link | The two links differ and the first still works |
| 8 | Use a profile linked to another organization | **This partner profile is already linked to a different organization**; nothing links |

After case 8, reset by having an admin or owner of the linked organization unlink it under **Linked accounts**, then issue a new link.

Two review checks accompany the table. Links must be created at click time, never in advance for an email read later. Each link must be shown only to its own customer, because anyone holding it can use it until expiry.